`multiagent.multiagent_20261001.subagents` is an attribute of the `anthropic_beta_agent` resource in the Anthropic Terraform provider, which is in public beta. The resource represents a Claude Managed Agents agent, and this attribute decides whether that agent can spawn session threads. It is set through one of two optional nested attributes. `disabled` is an empty block with no fields. `enabled` accepts two optional attributes of its own, `inline_agents` and `predefined_agents`.

```terraform
multiagent = { multiagent_20261001 = { subagents = { disabled = {} } } }
```